`workflow_run.status_ended` is the last event of a workflow run in Claude Managed Agents (beta). A run is one execution of a workflow, the program an agent writes to run many agents and combine what they return. The event names the run in `workflow_run_id` and reports how it ended in `result`. This one belongs to a run that completed:

```json
{
  "type": "workflow_run.status_ended",
  "id": "sevt_01ghi...",
  "workflow_run_id": "wrun_01J8XkN5uT3vHpLqRfWdY2",
  "result": { "type": "completed" },
  "processed_at": "2026-10-09T14:09:12Z"
}
```